**Seeing how a Zoom subscription changed**

To retrieve the changes or versions of a subscription in the Zoom Commerce API, a caller supplies the subscription number in the path and ends that path with `versions`. The method is GET, and the base URL is `https://api.zoom.us/v2`:

```http
GET /commerce/subscriptions/{subscriptionNumber}/versions
```

In the Commerce reference that ships with the rest-api skill of the partner-built Zoom plugin for Claude (anthropics/knowledge-work-plugins), this endpoint carries the operation ID `getSubscriptionVersions`.